**Troubleshooting: surprising output from a Wolfram Alpha tool used with Claude**

These entries apply to Python applications modeled on the Claude Cookbook recipe of April 3, 2024, which connects the Wolfram Alpha LLM API to Claude as a tool called `wolfram_alpha`. The recipe's code selects the model `claude-haiku-5-5`, and the behavior described below comes from its printed sample run.

**The tool result is much longer than the question warrants.** The recipe's own example shows the same thing. A request for the 5 most populous countries produced the ranking and then a run of extra sections: capital cities, names, demographics, geographic and economic properties, employment data, flags, locations, Wikipedia page hits history and the UN Human Development Index. The recipe passed the whole string to Claude without trimming it.

**Flags or other visuals don't show up as pictures.** In the example, the API's text result referred to visual content by address. The locations section, for instance, consisted of this:

```
Locations:
image: https://www6b3.wolframalpha.com/Calculate/MSP/MSP2445241bhh00e1he97fd00002684a23aaahea47d?MSPStoreType=image/png&s=14
```

Flags and page hits history used `image:` lines with URLs in the same way. The string that Claude received contained no embedded image data.

**The final answer omits data that the tool returned.** Claude condensed the result in the sample run. Its reply was a numbered list of India, China, the United States, Indonesia and Pakistan with their populations, followed by a brief summary that gave a combined figure of about 3.71 billion people. GDP and unemployment rates were present in the tool output but absent from the reply, since the user had asked only about population.